For Claude to budget a long-running Python cell, it helps to know that each cell in programmatic tool calling (sandbox code calling a request's other tools) is limited to 90 seconds of wall-clock time. One version of the Claude API code execution tool states that limit to Claude in its tool description while keeping the runtime of `code_execution_20260120`. That version is `code_execution_20260521`, selected in the Python SDK with:

```python
tools=[{"type": "code_execution_20260521", "name": "code_execution"}]
```